**`SessionMessage.parent_agent_id` (Python Agent SDK 0.2.140 or later)**

`parent_agent_id` is a `str | None` property of `SessionMessage`, the type returned by `get_session_messages()` in the Python Agent SDK. For a message from a nested subagent, meaning a subagent whose parent is another subagent, it holds the agent id of that parent subagent. It is `None` for main-session messages, for top-level subagent messages, and for older sessions. The property requires Python Agent SDK 0.2.140 or later.

```python
from claude_agent_sdk import get_session_messages

for msg in get_session_messages("550e8400-e29b-41d4-a716-446655440000"):
    print(msg.uuid, msg.parent_agent_id)
```